**Where the installer lives, and how many copies to install**

A DevOps engineer at a game studio has two self-hosted Claude Managed Agents environments, one for testing and one for live work. He has started writing Kubernetes manifests by hand and wonders whether a single deployment could serve both.

Hand-written manifests are unnecessary. Claude Managed Agents sandboxes install on Kubernetes with a Helm chart named `cma-sandboxes`. Every sandboxes release, tagged `sandboxes-v<version>`, publishes the chart to this address:

```
oci://us-docker.pkg.dev/anthropic-public-registry/sandboxes/charts/cma-sandboxes
```

A single installation will not cover both environments, though. One Helm release holds the sandboxes of one environment, and it lives in a namespace of its own. The engineer therefore installs the chart twice: one Helm release in one namespace for the testing environment, and a second Helm release in a different namespace for the live one.